An MCP server that demands OAuth or a bearer token still demands it behind an MCP tunnel on Claude Platform (research preview), since the tunnel transports traffic and does not log in. The credential goes in a vault; unauthenticated servers need no such step. During Claude Managed Agents session creation in the Claude Console, the server card offers **Connect** for saving one. Alternatively it reads **Needs vault**, in which case you go to **Credential vaults** and add a vault with a credential for the URL on the **Resolves to** line.